Running Model Context Protocol (MCP) servers behind a load balancer, platform engineer Hamid has been pinning each client to one machine. He wants to know what the protocol project has decided about state, sessions and the flow of requests.

The place to look is the set of Specification Enhancement Proposals (SEPs), which are how major MCP changes get proposed. Five Standards Track SEPs on this theme have status Final, meaning finalized with the reference implementation complete:

- SEP-2575, "Make MCP Stateless" (created 2025-06-18)
- SEP-2567, "Sessionless MCP via Explicit State Handles" (2026-03-11)
- SEP-2322, "Multi Round-Trip Requests" (2026-02-03)
- SEP-2260, "Require Server requests to be associated with a Client request" (2026-02-16)
- SEP-2549, "TTL for List Results" (2026-04-09)

Hamid can open each specification and rationale on the MCP docs site by number, starting with `/seps/2575` and `/seps/2567`.